**A broader scope can satisfy a narrower requirement in MCP**

An access token sent to an MCP server might hold a broad scope that implies the narrower scope an operation calls for, without listing the narrower one by name. The server has to take that implication into account when judging if the token is enough. In version 2026-07-28 of the Model Context Protocol authorization specification, which covers HTTP-based transports, this is a MUST-level rule, and such relationships between scopes are termed scope hierarchies.